After her team tightened outbound networking, Grace found that the setup step which downloads tools before each Claude Code session hangs, and SSH clones fail too.

On a Claude Code self-hosted runner, three kinds of traffic skip the self-hosted Agent Proxy: lifecycle hooks' own network calls, SSH clones, and pushes that the runner makes with your own git credentials. They run as the runner's user, so the runner egress rule, which restricts that user's outbound traffic, blocks them. Grace can open a host for them, but any host she opens is open to sessions too, since sessions run as the same user.

One kind of git traffic can avoid this. Git fetches from Anthropic-managed git at the Anthropic API can go through the proxy, unless the runner registers directly with Anthropic.